An internal tools team runs code-review agents and wants an admin page that shows which runs exist, what state each is in, and what each has consumed. They had planned to reconstruct all of it from their own logs.

Claude Managed Agents exposes this on the session object. In the Python SDK, `client.beta.sessions.retrieve` takes a session ID (these begin with `sesn_`) and returns that session's details, including `status` and `usage`. `client.beta.sessions.list()` lists sessions.

```python
session = client.beta.sessions.retrieve(session_id="sesn_011CZxAbc123Def456")
print(session.status, session.usage)

sessions = client.beta.sessions.list()
```

The admin page can call `list()` for its overview and `retrieve(session_id=...)` when someone opens a single run. Both methods are under `client.beta.sessions`, in the beta namespace of the `anthropic` client.